A lone policy staffer at an advocacy group has piles of research on state laws and no colleagues to help turn it into something supporters can act on. She wonders whether one person can manage that.

A nonprofit quoted on Anthropic's Claude for Nonprofits page describes a similar case. It said that with Claude's help, its one-person government affairs team turned the organization's analysis of more than 750 state anti-trafficking policies into recommendations. Local advocates can take those recommendations to their legislators to close gaps that leave people vulnerable. The analysis was the nonprofit's own, and Claude helped with converting it into recommendations. The organization summed up the role this way: "We think of Claude as a research fellow who never gets tired."